**Must I download a service account key file to use Claude Models on Google Cloud (Anthropic managed)? I'd rather not pass JSON files around.**

No. A key file is only one of several options. The SDK clients for this platform (in beta) get their Google access token from Application Default Credentials, which can come from any of these:

- your own sign-in on a development machine, with `gcloud auth application-default login`
- the attached service account, when the code runs on Google Cloud
- Google's Workload Identity Federation
- service account impersonation
- a key file, whose location you give in `GOOGLE_APPLICATION_CREDENTIALS`

Four of the five avoid that key file. Whichever identity ends up making the calls needs `roles/claude.user` on the project.